**New to this. What can the JFrog plugin for Claude Code actually do?**

JFrog's listing groups the plugin's key capabilities into four areas:

- **Artifact checks:** vulnerability scanning, provenance verification and curation checks on artifacts.
- **Governance:** governance of MCP tools and AI assets.
- **Visibility:** a view into build and artifact metadata.
- **Project administration:** tasks such as repository creation and permission management.

These capabilities become available in Claude Code once the plugin is installed and authenticated. For instance, the listing's sample prompt "Which build produced artifact-name in repo-name?" asks about build and artifact metadata, while provisioning a project and creating a repository for it falls under project administration.